**Q: How do I remove a single path pattern from a Claude Tag domain entry while keeping the rest?**

Send the list as it should look afterward. In the Claude Tag API (beta, Claude Enterprise organizations only), each `match` list in an update replaces the stored list, with no merging. If `path_patterns` holds `^/docs/`, `^/help/`, and `^/old/`, this Python SDK call drops the last one:

```python
client = anthropic.Anthropic()

domain = client.beta.organization.claude_tag.bundles.domains.update(
    "apr_01Tk7mWb4XcQ9dF2yLs8Vn3e",
    bundle_id="capp_011CZkZjLP1cWxj5EtMmdgbq",
    match={"path_patterns": ["^/docs/", "^/help/"]},
)
```

The same rule covers additions: to add an item to `methods` or `path_patterns`, include the existing items along with the new one, because any item missing from the list you send is gone. Lists that you don't send keep their values.